**Once a hedge fund like Walleye Capital has run its model tests, what does it actually do with the results?**

Anthropic's article "How to evaluate new models" describes two uses. First, the evals help Walleye's team understand where in the workflow it can rely on a model and where a person still needs to be more closely involved. Second, they help Walleye determine how the instructions, tools, and harness around the model should improve. The evals behind these decisions are built on the same kind of tasks Walleye's researchers work on, run in the same environment those researchers use.